**Cowork can follow Chat in a Claude for Government rollout**

Cowork is one of the three parts of Claude Desktop that agency users get with Claude for Government, alongside Chat and Code. It doesn't have to be enabled at the start of a deployment. An agency moving from Claude for Government Web can roll out Chat first and enable Cowork later, which suits a fleet where some devices aren't ready for Cowork.